**Setting the 1-hour TTL in both places for an agent loop**

The 1-hour TTL (cache lifetime) has to be set twice in a Claude API agent loop that pairs an explicit system-prefix marker with top-level automatic caching. Each defaults to 5 minutes. Setting `ttl: "1h"` only at the top level puts a 1-hour entry after a 5-minute marker, violating the rule that longer TTLs come first. A 1-hour marker followed by a 5-minute tail is permitted.

```json
{
  "cache_control": {"type": "ephemeral", "ttl": "1h"},
  "system": [
    {"type": "text", "text": "<static prompt>", "cache_control": {"type": "ephemeral", "ttl": "1h"}}
  ]
}
```